A two-person team behind a gardening-advice chatbot wants to cap its test workspace once, so experiments don't crowd out real users. They've started drafting a script for a change they may never repeat.

No code is needed. Workspace rate limits can be set by hand on the Rate limits page in the Claude Console, at `https://platform.claude.com/spending/rate-limits`. There are two steps to reach the setting: select the workspace from the **Workspace** dropdown menu, then click **Edit** next to a model.

The programmatic route is the Set Workspace Rate Limits endpoint of Claude Platform's Rate Limits API. It requires Admin API credentials, isn't available on Claude Platform on AWS, and suits provisioning automation that sets and clears limits for each workspace. The enforced value is the lower of the workspace's override and the organization-level limit.